**Which MCP tunnel endpoint is going away**

MCP tunnel management is moving from the Claude Admin API to `/v1/tunnels` on the Claude API, with a migration window in between. When that window is over, the superseded Admin API route for swapping a tunnel's token will be removed. The route in question is the beta Rotate Tunnel Token endpoint, `POST /v1/organizations/tunnels/{tunnel_id}/rotate_token`, which now carries a deprecated status.